The beta header value `admin-user-sign-out-2026-10-08` is required on every request to `POST /v1/organizations/users/{user_id}/sign_out`, the beta Admin API endpoint that signs a Claude Enterprise member out everywhere:

```
anthropic-beta: admin-user-sign-out-2026-10-08
```

Leaving the header off produces a 400 whose message names the value. The SDK and the `ant` CLI add it automatically. If the installed version of either doesn't have the endpoint, the request can go over HTTP with this header set.